**When users can browse a site but Claude can't use it**

In the built-in browser of Claude Desktop on third-party (3P), a page can load normally for the user while Claude is unable to read it or take actions on it. This happens when the app fails to complete its site safety check for that site. A firewall rule is one thing to examine, since the check depends on reaching a specific host. The organization's firewall has to allow `releases.claude.com`.